**Q: Our team is brainstorming and I'm curious what people would even build as a plugin inside Zoom Mail. Any concrete ideas?**

The Zoom Mail reference in the partner-built Zoom plugin for Claude names five use cases for mail plugins, which are Zoom Apps SDK apps running in the Zoom Mail tab. An email templates plugin inserts pre-built templates. A signature manager supplies dynamic email signatures. A meeting links plugin automatically inserts Zoom meeting links. CRM integration pulls contact information into emails. The fifth is translation, where the plugin translates email content. For placing content into a message, the same reference shows the SDK method `insertContentToMailActiveEditor`, which adds HTML to the active mail composer.